**The MCP client and its session in Python**

MCP (Model Context Protocol) is an open standard with two sides. A server offers functionality such as tools, and a client lets an application talk to that server and use what it offers. The client is the bridge between application code and the server, and through it the server's functionality becomes available to Claude and to other parts of the system.

A real project normally implements only one of the two sides, either an MCP client or an MCP server. The Claude Academy course "Claude with Amazon Bedrock" builds both in a single project purely so that learners can see how they work together.

On the client side of that project, the file `mcp_client.py` holds two components that cooperate:

| Component | Where it comes from | Role |
|---|---|---|
| MCP Client | A custom class written for the project | Makes the session easier to use |
| Client Session | Part of the MCP Python SDK | The actual connection to the server |

The split exists because of resource handling. The client session takes care of the low-level communication with the MCP server, but it needs careful resource cleanup when the program shuts down. Wrapping the session in a custom class lets that class manage the cleanup automatically, so the rest of the application works with the wrapper while the session inside it carries the messages to and from the server.